You get `claude_tag_credentials_not_enabled` when you try to delete a credential from a Claude Tag Bundle and your organization can't use the credential endpoints. The Claude Tag API (beta, Claude Enterprise only) returns it as a `403` access error with this message:

```text
Bundle Credentials are not enabled for this organization; an organization owner can delete the credential in claude.ai
```

The credential can still be removed. Ask an organization owner to delete it in claude.ai.